Using a customer-managed key with a new Enterprise Frontier Safeguards (EFS) workspace adds one field to the Claude Platform Admin API create request, alongside the two storage fields. That attachment is permanent. The field is `external_key_id`, and its capitalization is easy to get wrong across languages: PHP ends it in uppercase as `externalKeyID`, Java uses `externalKeyId`, and both Go and C# use `ExternalKeyID`.